**ZDR and Claude Managed Agents**

*Managed Agents: ZDR-eligible, yes or no?*

No, with a single exception. Claude Managed Agents, currently in beta, is not eligible for zero data retention (ZDR). The exception is self-hosted Managed Agents under Legacy ZDR.

Sessions in Managed Agents are stateful resources, which means their data is kept rather than handled as a one-off request. A session's transcript persists until you delete it. If you don't want an old transcript to remain, deleting it is your job.